**Q: Shape of the exit ticket entry in a social studies `lesson.json`? And where do the sorting criteria go?**

In Anthropic's `k12-lesson-plan-creation` skill, the exit ticket (the closing task in which students answer the supporting question with evidence) is registered as `shared.exit_ticket` with this shape:

```
{student: <exit-ticket prompt>, teacher?: <collection note>}
```

The `student` field holds the prompt, and `teacher?` is for a collection note. The three sort entries, which use standard labels and explicit criteria, are kept outside that key. They form a `cards` block that Claude places in the lesson plan after pulling in the exit ticket, and the skill points to `example_lesson.json` as the model.